**I'm building a transcript panel for our Claude Managed Agents sessions. Can I count on everything from the advisor being readable text?**

Don't build on that assumption. The advisor in Claude Managed Agents, which a session can consult mid-turn, has two forms of delivery: plaintext and redacted. A panel that expects only plaintext would miss the second form, so design it with both in mind.

The other concept to plan for is consultation threads, which are part of how the advisor feature works. Both concerns apply once the advisor is switched on, and that happens through `advisor: {type: "enabled", model}` inside the agent's `multiagent` configuration. To inspect a session without writing code, use the Console session viewer, which shows its transcript, per-tool stats, cost and threads.